**Planning memo: moving our two workloads to Claude Fable 5.2**

To the platform team:

Before we switch models I want to know how much reasoning our code invalidates. Claude Fable 5.2 has preserved thinking, meaning that a `thinking` block we send back must still match the `system` prompt, `tools` and messages that preceded it. An edit that spoils the match is a prefix break.

**Two workstreams.** Our chat product and our background browsing agent share a Claude API key, yet they are different harnesses. Each gets its own break profile, its own fixes and its own validation.

**Chat.** The captures come from an older model and set a custom `temperature`. Claude Fable 5.2 rejects non-default `temperature`, `top_p` or `top_k` before the check runs, and does the same for `thinking.type` of `enabled` or `disabled`, a `tool_choice` forced to `any` or `tool`, and a final assistant prefill. We list and convert these first.

**Agent.** It uses the `computer_20251124` tool, a 400 on Claude Fable 5.2 outside Amazon Bedrock. An advisor other than `claude-fable-5-2` or `claude-mythos-5-2` fails likewise. No conversion of a capture gets around either, so we measure the agent on its current model, assuming that model runs the check.

**Baseline.** From a probe of one test slice per workload, recorded before any fix: the share of conversations with at least one break, and the turn of each first break. Chat's existing eval score counts as a clean baseline only if those runs drew no 400s from the check.

**The agent has no eval.** The report will say so prominently, and work continues. Dropped thinking blocks can be counted, and any fix that removes a history edit is safe to propose. We build a minimal eval for a new compaction scheme, dropping thinking at a boundary, or changing what Claude is told or trusts.